Three Fable models (5.2, 5.1, 5), three Mythos models (5.2, 5.1, 5), three Opus models (5.6, 5.5, 5), two Sonnet models (5.6, 5.5), and Claude Haiku 5.5 add up to twelve. To have all of them supported for SDK-driven retries after a refusal, call Claude through the Claude API, either Google Cloud option (Anthropic managed or Google managed), or Microsoft Foundry hosted on Anthropic. Those platforms carry the largest list for client-side fallback, a middleware feature in beta on the Messages API.